**Q: I heard Claude Opus 4 and Opus 4.1 were deprecated at the same time in the Python SDK. Is that what happened?**

No, those were two separate releases nearly two months apart. The Anthropic Python SDK marked Claude Opus 4 as deprecated in version 0.95.0 on 2026-04-14, together with Claude Sonnet 4. Claude Opus 4.1 was not part of that change. It was marked as deprecated later, in version 0.106.0 on 2026-06-05. So the April release covered Claude Sonnet 4 and Claude Opus 4, while the June release covered Claude Opus 4.1.